Usage notes are instructions that a team leaves for Claude inside a design system, the reusable record of a brand's colors, type and components. A note explains how to use a color, a type style or a component, and also when not to use it. Before building with a component, Claude reads that component's note. This makes the note the right place for a rule when Claude repeatedly misuses one color or component. Design systems are in beta on Claude's Pro, Max, Ultra, Team and Enterprise plans and aren't offered on Free.